**CRIS: how AWS routes Claude traffic on Bedrock**

CRIS stands for cross-region inference, the AWS mechanism that routes Claude requests on Amazon Bedrock. You steer it with the prefix at the start of the inference profile ID, which is one of `global`, `us`, `eu`, `jp` or `au`. Each Claude model takes its own subset of these prefixes. Because AWS adds prefixes over a model's life, the table Anthropic publishes may not match AWS's Anthropic model cards.